A minor release can still break a working configuration for the Anthropic Terraform provider. Some backward-incompatible changes can ship in minor versions, even though the provider generally follows Semantic Versioning 2.0.0. Its beta status adds a second risk, since resource types and arguments can change enough to need edits on your side. The way to keep the timing of an upgrade in your hands is to commit the Terraform lock file.